# Questions and answers about the data-consolidate skill

**What is it?**
It is a skill in Claude for Manufacturing, an Anthropic plugin kept in the anthropics/claude-plugins-official repository on GitHub. It joins scheduled exports and connector data into a single working dataset.

**Which records end up in the dataset?**
ERP (enterprise resource planning) items, sales orders, production work orders, purchase orders, inventory, routings and closed-job operation actuals are included. So are assets and maintenance work orders from the CMMS, the plant's maintenance system, along with the MES (manufacturing execution system), historian, quality and planning files that land in the Microsoft 365 export folder.

**When should it run?**
It should run before any reporting or quoting skill, and whenever someone says "pull the data together," "consolidate the exports," "build the dataset," "join production to the ERP," or "why don't these numbers match."

**Will production or downtime data ever come through a connector?**
The skill says no. Actual production output, downtime events, inspection and quality results, and planning or schedule data have no connector and never will. Downtime arrives as CSV from the MES or historian, and the other three arrive as CSV or XLSX. Working from files is the intended design. Maintenance differs: assets and maintenance work orders use the CMMS connector, with the maintenance export as the alternative.

**How does it know which machines belong to which work center?**
The `onboarding` skill writes a `## Plant context` block, and `### Machining data` within it holds the machine class to work center and cell map, the time units and other machining details. When `### Machining data` is absent, the skill directs Claude to mention it once and proceed.